A tooling engineer favors one fixture design out of three and expects pushback: finance weighs cost more heavily than she did, and production weighs ease of build. She wants to know whether her pick survives their priorities and how firmly she can recommend it.

The trade-study-report skill in the Claude for Manufacturing plugin handles this as the first question of its sensitivity analysis: does the winner change? A trade study ranks options by weighted scores, so the skill has Claude recompute the ranking at each weighting in the plausible range, meaning the range a reasonable reviewer would actually consider. If the same option wins throughout, the skill calls that "a strong, defensible recommendation" and says the memo should say so plainly. Should her fixture lead at every weighting tested, the memo states that result directly.